**What a manifest `skills` entry should point at**

In a Claude Code plugin manifest, entries under `skills` take directories, not files. The right target is the folder containing a skill's `SKILL.md`, or `.` when `SKILL.md` is at the root level. An entry that ends at the `SKILL.md` file itself is caught by `claude plugin validate`, which reports it as `Path is a file; skills entries must be directories containing SKILL.md`.